**Forum reply: "My prompt edit gave me a new version number. Did I duplicate my agent?"**

*The question, from a developer using Claude Managed Agents with the Ruby SDK:* after changing an agent's system prompt, the object that came back reported a different `version` than before. Was something copied by mistake?

*The reply.* Nothing went wrong. An agent in Managed Agents is immutable per version. When an update changes it, the platform records a new version and does not rewrite the one you had. Your call probably resembled this one, with the agent ID first, then the version you were holding, then the field to change:

```ruby
updated_agent = client.beta.agents.update(
  agent.id,
  version: agent.version,
  system_: "You are a helpful coding agent. Always write tests."
)
```

`updated_agent.version` is the version your edit produced. To see it next to the earlier ones, page through the list under the same agent ID:

```ruby
client.beta.agents.versions.list(agent.id).auto_paging_each do |version|
  puts "Version #{version.version}: #{version.updated_at.iso8601}"
end
```

Making an agent is a different call, `client.beta.agents.create`. It shares the `client.beta.agents` namespace with `update`, `versions.list` and `archive`, and those three act on an existing agent whose ID is their first positional argument.

When you are finished with the agent, archive it and log the time from the result:

```ruby
archived = client.beta.agents.archive(agent.id)
puts "Archived at: #{archived.archived_at.iso8601}"
```

Both `updated_at` and `archived_at` respond to `.iso8601`, so the two log formats match.